**Design note: model and effort controls in Claude Desktop, June 2026**

Choosing a model and choosing how much effort it applies are separate controls in Claude Desktop. Three releases between 2026-06-05 and 2026-06-11 changed them, and each change applied to a particular part of the app.

*Code: effort.* Version 1.11187.4 (2026-06-05) put Ultracode on the effort slider. Selecting it did two things at once. It chose the highest effort level, and it turned on dynamic workflows for that session.

*Cowork: effort and thinking.* The same version gave local Cowork projects in-session controls for effort and thinking. Ultracode was listed among the Code changes, and these controls were the Cowork addition. That release also made Cowork warn about low disk space before downloading the files it needs to run.

*Third-party deployments: available models.* For third-party (3P) deployments, v1.11847.5 (2026-06-09) added the Fable model family. It added Mythos too, limited to organizations that have access to it.

*Code: model memory.* With v1.12603.1 (2026-06-11), the model picker in Code began remembering the user's last model choice. Separately, that release added Find Next and Find Previous keyboard shortcuts to in-app search as a general change.

| Control | Where | First version |
|---|---|---|
| Ultracode | Code effort slider | v1.11187.4 |
| Effort and thinking controls | Local Cowork projects | v1.11187.4 |
| Fable, and Mythos with access | 3P deployments | v1.11847.5 |
| Remembered model choice | Code model picker | v1.12603.1 |